**Q: I'm new to this, so bear with me. A coworker told me that REVIEW.md is only an ignore list, so all it can do is tell Claude Code's local review which files to leave alone. Is that right?**

That is only part of it. Skipped paths are one of three kinds of instruction that local code reviews in Claude Code follow, as Anthropic's changelog described on Nov 30, 2026. The reviews also follow the severity guidance your team wrote and any extra checks it added. All three come from the root REVIEW.md on your repository's default branch. Anthropic's stated purpose is that local reviews check for what your team cares about, which goes beyond leaving certain files out.